# Code review: a team's Claude Code environment script for Google Cloud's Agent Platform

This excerpt comes from a Bash script that configures Claude Code on Google Cloud's Agent Platform (formerly Vertex AI). Its author wants a 1M token context window on Sonnet 4.6, and wants requests to fail when a model is rejected as unavailable.

```bash
export CLOUD_ML_REGION=global
export ANTHROPIC_DEFAULT_SONNET_MODEL='claude-sonnet-4-6'
export ANTHROPIC_DEFAULT_HAIKU_MODEL='claude-haiku-4-5@20251001'
export CLAUDE_CODE_DISABLE_MODEL_ACCESS_FALLBACK=1
```

**Line 1.** Before merging, look up each model's "Supported features" in Model Garden and confirm global endpoint support. That is the check to make if `global` produces a "model not found" 404. An unsupported model can be replaced through `ANTHROPIC_MODEL` or `ANTHROPIC_DEFAULT_HAIKU_MODEL`, or kept by setting its `VERTEX_REGION_CLAUDE_*` variable to a region or multi-region location.

**Line 2.** As written, this misses the 1M goal. Sonnet 4.6, like Opus 4.6, reaches that window when its `[1m]` variant is selected. The setup wizard offers the option when it pins either model, but a manual pin needs the suffix:

```bash
export ANTHROPIC_DEFAULT_SONNET_MODEL='claude-sonnet-4-6[1m]'
```

**Line 4.** The variable is the right one: it makes rejected requests fail instead of switching to another model. It doesn't override a fallback model chain, though. Anyone who configured one must remove it, or Claude Code still moves to that fallback.

**Outside the script.** Accounts that run Claude Code also need IAM access. The `roles/aiplatform.user` role includes `aiplatform.endpoints.predict`, which model invocation and token counting require. If the team prefers narrower access, a custom role holding only that permission is the alternative.